**Worked example: taking an MCP server from a URL to Claude's directory**

Priya works at a company on a Claude Team plan and has built a remote Model Context Protocol (MCP) server for the company's scheduling product. In Claude, such a server appears as a connector, and people can get it in three ways: as a custom connector, from the directory, or inside a plugin.

She begins with testing, which is done against the real Claude client and not a staging environment. She validates the auth flows in the MCP Inspector, tunnels her local build, adds it to Claude as a custom connector, and sets up a test account for Verified review.

Her goal is for customers to discover the connector on their own, which calls for a directory listing. The listing goes live only once Anthropic has approved the server, and it then makes the connector findable in claude.ai on the web, the Claude desktop and mobile apps, and Cowork.

Who files the submission depends on the plan. Submitting is open to anyone on a paid Claude plan, with one exception: on Team and Enterprise, an Owner submits. Priya is not an Owner, so she asks the colleague who holds that role to send the connector for review.

A teammate asks whether the listed connector will run on a different system from the custom connector she tested. It will not, since directory and custom connectors share the same infrastructure.